**Is it worth spelling out the memo's sections, or should I let Claude organize it however it likes?**

Spell them out. When you ask Claude Cowork for a legal research memo, dictate the structure: question presented, short answer, discussion and open issues. Your readers expect that format, so the draft you get back is one you can edit rather than one you have to rewrite. The recommended prompt does this in a single clause: "draft a research memo: question presented, short answer, the discussion grouped by authority, and a list of open issues."